**Letting designers show Claude what is on screen**

Designers at an architecture practice want to show Claude the drawing in front of them, or the file open in another program. The office administrator wants to state in Claude Desktop's managed configuration that both are allowed.

Claude Desktop v3.6556.1 (2026-10-22) added two boolean keys. `quickEntryScreenshotsEnabled` allows screenshots of the screen and other apps. `quickEntryFileSharingEnabled` allows sharing files open in other apps. They are separate keys, so each gets its own value.

Those names are for device management (MDM) by plist or registry. The practice uses a local configuration file, which takes the same JSON shape as bootstrap remote configuration:

```json
{
  "workspace": {
    "quickEntry": {
      "screenshotsEnabled": true,
      "fileSharingEnabled": true
    }
  }
}
```